"Bring Your Own Proxy" is an advanced option described in the Anthropic Sandbox Runtime (srt) README, in which the sandbox uses the user's own proxy instead of the built-in ones. It enables traffic inspection and modification with tools like mitmproxy, custom filtering logic beyond simple domain allowlists, and audit logging of all network requests. The README's example starts mitmproxy with a custom filtering script:

```bash
mitmproxy -s custom_filter.py --listen-port 8888
```

The README notes that custom proxy configuration is not yet supported in the new configuration format and will be added in a future release.